**Worked example: a café changes its opening hours**

Suppose a café decides to open earlier and wants customers to know. The owner uses Windsor.ai for Social Media, a Claude marketplace plugin for publishing and managing organic (unpaid) social media from Claude by way of Windsor.ai. Each step below relies on a capability stated in the plugin's marketplace listing.

First, the owner asks Claude to correct the business record. The listing says the plugin can update hours and listing details on Google Business Profile, the café's business listing on Google, so the new opening time is entered there.

Second comes the announcement. On Google Business Profile it can go out as a local post. On the café's Facebook Page and its LinkedIn company page, the listing supports text and photo posts, so the owner chooses a photo of the counter with a short note about the new time. For Threads, where text and image posts are supported, a text post is enough.

Third, the owner asks how the account is doing. Among the figures that the plugin reports on, per its listing, are reach, views, engagement and follower growth. Reels watch time is also on that list and would matter if the café had posted a Reel on Instagram. The whole sequence, from editing hours to reading metrics, is directed from Claude.